A team that is building a common kind of application with Claude, and wants detailed guidance aimed at production, can start from https://platform.claude.com/docs/en/about-claude/use-case-guides/overview. That page is the overview for a set of in-depth guides on building common use cases. In the Claude Platform documentation, they go by the name use case guides.